**Worked example: pricing a small Claude purchase for a government office**

Suppose a government office wants to give 12 staff members access to Anthropic's Claude and is weighing Claude Enterprise against Claude for Government, Anthropic's FedRAMP High offering.

**Claude Enterprise.** The plan costs $20 per seat per month, billed annually, and it has a 20-seat minimum. The office therefore pays for 20 seats even though it has 12 users: 20 seats × $20 × 12 months = $4,800 a year. That sum covers seats only, because usage is billed separately at standard API rates.

**Claude for Government.** Here the 12-person headcount creates no seat charge, since the product has neither a per-seat fee nor a seat minimum. The office would prepay for usage in fixed increments, under a hard not-to-exceed cap. To learn the price, it contacts Anthropic sales.

**Reviewing the documentation.** If reviewers ask about Claude Enterprise and the NIST SP 800-171r3 standard, they can obtain a third-party attestation under a nondisclosure agreement (NDA), titled "[Anthropic] 2026 NIST 800-171r3 Attestation Letter". The letter is neither a government authorization nor a CMMC certification, which leaves the office to determine its suitability.

**Choosing a seller.** As a government entity, the office can purchase from Anthropic directly or go through the reseller and distributor Carahsoft, where Claude is offered on the GSA Multiple Award Schedule and on cooperative contracts such as OMNIA Partners and NASPO ValuePoint. A commercial company in the same position could not procure via Carahsoft.